**How do I make Claude Code ask me every single time before Claude loads a skill from an MCP server, even in `bypassPermissions`?**

Use an ask rule or the **Restrict to Always ask** option. With either one, Claude needs your approval each time it loads an MCP skill, and that holds in auto, plan, and `bypassPermissions` modes. In the terminal, run `/permissions` and add a rule like this to `ask` for a server named `docs` (Claude Code v2.1.331 or later):

```text
Skill(mcp__docs__*)
```

One gap to know about: when you type a skill's command at the prompt, such as `/docs:pdf report.pdf`, or send it over Remote Control, the skill can load without approval.